Claude projects, redesigned and in beta on Team and Enterprise plans, come with example uses from Anthropic for knowledge work. In one, a user asks Claude to prepare for a launch, and Claude builds the launch page, writes the support FAQ and drafts the announcement email, each in a separate thread. In another, the user uploads a support ticket export and asks for the 10 most common integration mistakes; Claude writes them up in the project so later threads can build on them.